The `compact-2026-01-12` header must accompany any Claude Messages API request that uses threshold compaction. It is a beta header, matching the feature's beta status. The request also carries a `compact_20260112` edit in `context_management.edits`, which opts in to having older context summarized when input tokens reach the trigger: 150,000 by default, and never set below 50,000. The Messages API is the only API listed for this header.